An Admin API key opens Claude's beta Usage and Cost Analytics endpoints for a Console organization, as does an `org:admin` OAuth token, but other platforms ask for something else. A Claude Enterprise organization presents a key with the `read:analytics` scope. Claude Platform on AWS relies on IAM and limits each request to workspaces in its endpoint's region, so a complete picture across regions takes a request per region. The IAM actions to grant there are `ListAccountUsage` and `ListAccountCost`.